When the setup conversation asks for an AI policy, a past impact assessment or vendor agreements, a procurement lawyer has none to offer. His team handles these matters carefully but has written nothing down, and he suspects setup is pointless for him.

Anthropic's AI Governance plugin, ai-governance-legal in the claude-for-legal repository, addresses his case in its cold-start-interview skill. The skill tells Claude not to skip the "I have nothing" path. Its reasoning is that some of the best-run teams haven't documented anything yet, and the interview still has value for them. One condition comes attached. The practice profile, the configuration file that records how the team works and that the plugin's other skills read, must make clear which sections come from stated positions and which from reviewed documents. His spoken answers would go in marked as stated positions.